During `-p` runs, Agent SDK runs and cloud sessions, which Claude Code counts as non-interactive, a response that breaks off in the main conversation can carry on by itself. If it holds text and no tool calls, Claude Code picks the turn up from the partial output. The number of such continuations is limited, and after they run out the turn shows `The response above may be incomplete.` Versions earlier than v2.1.246 displayed that notice at the first cut-off.